**Q: My notes group Claude Opus 5 with Sonnet 5 and Fable 5 under a January 2026 cutoff. Did I get that right?**

Your notes need one correction. Claude Opus 5 was trained on data up until May 2026, not January 2026. The January 2026 date is correct for Claude Sonnet 5 and Claude Fable 5, but a knowledge cutoff (the date up to which training data runs) is set per model, and sharing the version number 5 doesn't mean sharing the date. May 2026 puts Opus 5 one month before Claude Opus 5.5, whose data runs up until June 2026. Claude Opus 5 may not be aware of events after May 2026 and may lack accurate information about them.